Halfway through a session, the host announces over the microphone that the shared server has moved to a new address, and a product manager wonders what she has to retype. In Agent Battle, Anthropic's Minecraft workshop on Claude Managed Agents, she never entered the address by hand. The event server URL and the world seed come from `.env.event`, a file in the `agent-battle` directory that `setup.sh`, the participant launcher, reads automatically.

She has two ways to get the new URL. Pulling the repository picks it up:

```bash
git pull
```

Or she can override the value herself, putting the announced address in place of the dots:

```bash
export EVENT_URL=...
```